A lab technician has read many times that big misses count more in linear regression because distances are squared. He can repeat the sentence, but he still mixes up two ideas: how far a point is from the line, and how much the line depends on that point.

An interactive scatter built by Claude in a Claude.ai chat addresses both problems. In the Claude Academy linear regression example, the scatter has a toggle for residuals (how far off each point is) and a toggle for influence (how much the fit depends on a point), so the difference shows up by dragging. The technician asks Claude for points that he can mess with while watching the line, and he can name those two toggles. Placing an outlier himself and watching the line pull toward it is what makes the squared-distance weighting click.